**Q: Yay, my test attestation landed in the SIEM through the Compliance API Activity Feed! So I'm finished testing the Security posture loop, right?**

One step remains: run the loop a second time. A correct loop reads that activity again, because each run re-reads a 4-hour look-back window, but it doesn't store it twice. The repeat run is your proof that deduplication on `id` works, and deduplication is required because consecutive runs overlap.

This is the part of the loop being exercised:

```text
for activity in page.data:
  if activity.id is not in stored_ids:
    store(activity)
    add activity.id to stored_ids
```

A second copy in the SIEM means the `id` check failed, so look at whether `stored_ids` still holds the activity's `id` when the next run begins.